**Q: A teammate told me cloud environments in Claude Managed Agents need their own environments-specific beta flag, and that it's optional anyway. Is either part right?**

Neither is. The beta header for cloud environments is the one named after Managed Agents as a whole, `managed-agents-2026-04-01`, and it is required. It is the only beta header listed for the feature, so you have no second value to track down. Copy the string exactly, including the date at the end. A cloud environment (`type: cloud`) defines the sandbox configuration where your agent runs, and the feature is in beta on every supported model across the Claude API, Claude Platform on AWS, and Claude Models on Google Cloud (Anthropic managed).